**Q: Tracker's hooked up to Claude Code over MCP. What do I type to get my top ticket fixed, and what do I end up with?**

Two short prompts are enough, given that the issue tracker is already connected via MCP (the one-time `.mcp.json` configuration):

```
> what's the top-priority issue assigned to me?
> go ahead and fix it
```

Claude Code queries the tracker and reads the ticket. It then finds the relevant code, proposes a fix and runs the tests. At the end of the session you have a diff to review, along with the context you need to close the ticket.